Claude Code can run the `ant` CLI on your behalf and operate directly on your Claude API resources, provided the CLI is installed and authenticated. It executes `ant` commands, parses their structured output, and completes your request from the results, without any custom integration code. Typical requests are listing recent agent sessions and summarizing which ones errored, uploading every PDF in `./reports` to the Files API and printing the resulting IDs, or pulling a session's events to see where the agent got stuck.